A travel-tech developer named Oskar wants Claude to review a proposed hiking itinerary for pacing, cost and scenery. He has been forcing all three checks into one shared prompt template with a single word swapped, believing that requests run side by side must match.

They don't have to. In a parallelization workflow, where a complex task is split into sub-tasks that run simultaneously and are then aggregated, the sub-tasks need not be identical. Each can have a specialized prompt, different tools, or a unique approach tailored to its purpose. Oskar can give the cost check a tool that he has built for prices, write the pacing check around daily distances, and let the scenery check use a descriptive prompt with no tools. A final request to Claude combines the three results.